**Briefing: Evaluating Asana on the Claude Marketplace**

**What it is.** Asana appears on the Claude Marketplace under the category of agentic work management platform, marked as powered by Claude. The listing's own description is "the operating system for human-agent teams." It says that enterprises run critical work on Asana from plan to outcome, and that this work spans people, AI agents, and business systems.

**What a team can start with.** Asana provides 30+ prebuilt agents, called AI Teammates, that are described as ready to go. They cover marketing, ops, and IT. The listing claims that these agents learn from a team's feedback, with the result that every workflow starts smarter than the one before.

**How agents are controlled.** Governance is built into Asana. Every agent gets four things:

- an identity
- scoped permissions
- spend limits
- an audit trail

The listing gives the reason for these controls as "so IT, Legal, and Finance can say yes."

**How to buy.** Asana can be purchased through the Claude Marketplace. An organization that has an existing Anthropic commitment can apply it to the purchase. The listing carries a "Request to buy" option, and it asks buyers to contact the team to find the right path for their organization.